**Our CI job touches the IP allowlist nightly. Do we really need a long-lived secret sitting in the pipeline?**

Not necessarily. In a Claude Console organization, an automated job whose platform has an identity provider can use a short-lived token through WIF instead of a stored key when it calls the Admin API's IP allowlist endpoints (beta). That leaves you with fewer stored keys.

For the keys you still need, limit who holds them: store each in a secrets manager and delete it when you no longer use it. Include older credentials in that cleanup, specifically Console Admin API keys that were created before your organization started using this API.